One step is left in retiring a sailing school's lesson-planner workspace: cutting Anthropic off from the Amazon S3 bucket. The engineer is reluctant to delete the CloudFormation stack, assuming that the bucket will go with it.

It won't. For customer-owned storage under Enterprise Frontier Safeguards (EFS, in beta), Anthropic's access ends when the bucket's IAM roles are removed, using whichever tool created them. With CloudFormation, that means deleting the bucket's stack, and the bucket and its key are kept. The deploy command holds the stack's name: `anthropic-storage-<RoleDigest>`, or `anthropic-storage-<organization ID>` for a setup with fixed role names. A team that built the roles with its own tooling deletes that bucket's IAM roles directly.

This is the last step, after the delete of the External Storage (Anthropic's record of the bucket) has finished. Redeploying the template later doesn't restore Anthropic's access.